**`thinking.type` of `"enabled"` on Claude 4.7 and later models**

In the Claude API, the value `"enabled"` for `thinking.type` selects extended thinking, the mode with a fixed `budget_tokens` budget. Claude 4.7 and later models, Claude Opus 5.6 among them, reject this value and return a 400 error. A project that plans to adopt one of these models has to convert its requests to adaptive thinking, which sets the type to `"adaptive"` and controls depth through `output_config.effort`.